**First-day walkthrough of Security Center for a new Owner in claude.ai**

1. **Find the page.** Look under **Organization settings** for the item named **Security posture** (https://claude.ai/admin-settings/security-center). The heading on the page it opens reads **Security Center**, so expect both names.

2. **Read the comments.** Some are labelled "reasons". That is the page's word for a comment on an accepted risk for an automatic control or an information-only control. They are not reserved for you: colleagues whose custom role has **Can view** or **Can manage** read them as well.

3. **Expect that a save can fail.** The page may refuse to save an attestation on account of its comment. Your status as Owner earns no exemption, because these refusals work the same way for every role.

4. **Treat clearing as permanent.** When an attestation is cleared, its comment is deleted for good, whether you clear it or someone else does. Members with **Can manage** can clear attestations too, and they can replace or delete comments that other people saved, yours included.

5. **Locate the off switch without using it.** **Turn off Security Center** sits in the actions menu at the end of the header row. Choosing it makes the Compliance API's Security posture endpoint return 404 for your organization until the page is on again.

6. **Recognize the off state.** If the page has been turned off, everyone who can see it gets no results and the message **Security Center is off**. You would also get a **Turn on** button, which appears only for members who can turn the page off and on.